A request hook, the executable named `request` that Claude Code's self-hosted Agent Proxy runs on requests, can block a request (exit code 2, with standard error as the 403 body) or answer it (exit code 3, with standard output as the whole response). Both happen before any session is checked. Put into a block message or an answer only what you would give any client that can reach the proxy, and escape any text from the request that you include in a response.